The Brand Voice plugin in the Claude marketplace includes three skills. They are named brand-voice-enforcement, discover-brand and guideline-generation. The brand-voice-enforcement skill applies brand guidelines to content creation, discover-brand orchestrates autonomous discovery of brand materials across enterprise platforms, and guideline-generation builds brand voice guidelines from source materials.